**Haiku just plows ahead on its own and never asks the stronger model for a plan. Is there a prompting fix that doesn't touch the system prompt?**

Yes: a mid-conversation nudge. With the advisor tool in the Claude Messages API (beta, header `advisor-tool-2026-03-01`), a lower-cost executor model can consult a higher-intelligence advisor model. When a Haiku executor finishes its first assistant turn with no advisor call, send a short reminder as an additional user message before the second assistant turn begins. In Anthropic's testing this lifted Claude Haiku 4.5 pass rates by roughly 7 percentage points. Leave it out for Opus executors, whose pass rates fell slightly, and leave it out if your system prompt tells the model to use the advisor sparingly.